**My job tracker marks results "ready" when the session goes idle**

*Self-hosted Claude Managed Agents. The agent writes reports under `/mnt/session/outputs`, and I show a download button at idle. Is that the right trigger?*

It can fire too early. A session can go idle before your server has stored its outputs. The better trigger is the `session.files_synced` event, which your server sends when it finishes copying a turn's outputs.

Plan for three limits. File events such as this one are in preview and subject to change. They require the `self-hosted-files-2026-12-09` beta in the `anthropic-beta` header. And a turn that changed no outputs produces no `session.files_synced` event, so your tracker needs a time limit, such as 5 minutes, on the wait.